**What Claude Managed Agents offers for bulk jobs**

Besides hosting agents, Claude Managed Agents gives developers a second way to build a big job in which the same step runs again and again over a long list of items. The first way is the Messages API. Picking Managed Agents brings two costs to weigh. Its inputs have to reach it, so files are uploaded or a GitHub repository is mounted. The product is also still in beta. Availability varies as well, because some platforms do not offer Managed Agents at all.